**Do I have to make the recommended change by hand?**

*I live in Claude Code most of the day. Risk detection flagged one of our self-hosted Claude Managed Agents agents and recommended a fix. Can I hand that off, or is it manual only?*

Both paths are available when you apply a risk detection fix. To edit the agent yourself, click **Open agent** and make the change.

To delegate it, look under **Fix with Claude Code**. Clicking **Show full prompt** lets you read the prompt, and **Open in** sends it to Claude Code.

Whichever you choose, the agent's existing sessions keep the tools that they started with. After the fix, interrupt any running sessions, then update each session's tools or archive it.